Crossword constructors wait a long time while Claude Sonnet 5.6 works out a grid, so the site's developer added an animation driven by a clock. It moves at the same speed whatever Claude is doing, and she would prefer a number tied to the actual work.

The Claude API can stream an estimated token count, a beta feature that shows how much Claude has thought so far. She turns it on by sending this beta header with the streaming request:

```
thinking-token-count-2026-05-13
```

With the header, `thinking_delta` events, which stream the contents of a thinking block, gain an `estimated_tokens` field. Each value approximates the reasoning tokens since the previous estimate and can be `null`, so she sums the numbers for her display. Claude Sonnet 5.6 and Claude Opus 5.6 send estimates with any `display` value; other models send them with any value except `"summarized"`. Billed tokens are in `usage`.